**Counting removed artifacts in the compliance feed**

The number of deletion records in Anthropic's Compliance API activity feed is not always the number of published artifacts that are gone. A retried deletion can give one artifact several records, and an artifact that Anthropic unpublished can be made available again by Anthropic. Removals are logged as `claude_published_artifact_deleted`, whether the creator, an organization admin, a Compliance API call or Anthropic (for a policy violation, say) deleted or unpublished the artifact. A reinstatement is logged as `claude_published_artifact_restored`, which undoes whatever deletion activity was recorded for it.